Help-desk technician Farid gets a ticket: Claude Code quits on launch, lists three possible credentials, and the user has no idea which one is on her machine. The text begins:

```text
Administrator policy requires a Cloud gateway sign-in on this machine; the Anthropic-issued credential configured here (ANTHROPIC_API_KEY, ANTHROPIC_AUTH_TOKEN, or apiKeyHelper) is not used.
```

That wording belongs to Claude Code v2.1.261 through v2.1.283. On those versions, the startup message on machines requiring the Claude apps gateway sign-in listed the possible credentials and didn't name the configured one.

Farid can skip the guessing. He has the user update Claude Code to v2.1.284 or later and start `claude` again. The newer message names the configured credential, says where it's set, and gives the step that removes it.